**What does Claude actually do day to day at Super Teacher?**

Super Teacher, an AI tutoring platform for elementary schools, uses Claude in two distinct ways, according to Anthropic's case study. In software development, Claude generates the initial code for educational games and interactive components, and human engineers review that code before deployment. In content creation, Claude writes first drafts of lessons, which experienced teachers then transform into engaging learning experiences. Both uses put Claude at the start of the work and a person after it, either an engineer or a teacher depending on the task.